**Q: "Get the Claude API token" step fails in our Claude Security workflow. Another team on Foundry gets `AADSTS70025`. What do these mean?**

When that step of the Claude Security GitHub Action fails, read the reason in the Claude Console's Authentication events tab. If you received a 401 and the tab shows no entry, the cause is usually a wrong rule ID, which is the value given in the federation input `anthropic_federation_rule_id`. A reason of `match_subject_prefix` means the subject pattern is wrong.

The other team's error is specific to Microsoft Foundry. `AADSTS70025` at the `azure/login` step means the application has no federated credential. The log of that step prints the subject that it sent, so the team can read the exact value there.